**What goes in the body of the Claude API's Update User call?**

One parameter: `role`, the new organization role for the User. The beta endpoint `POST /v1/organizations/users/{user_id}` defines five possible values for it: `"billing"`, `"claude_code_user"`, `"developer"`, `"managed"` and `"user"`. A minimal body looks like this:

```json
{
  "role": "user"
}
```

Not every organization accepts all five, because the valid values depend on the organization type. Console and API organizations take `user`, `developer`, `billing` and `claude_code_user`, whereas Claude Enterprise organizations take `user` and `managed`. Check which kind of organization you have before choosing a value.